Measuring drift requires a reference, so a run that was only a risk or scenario question and has no reference leaves out the drift part altogether. On other runs, each asset class is shown with its Target %, Current %, Drift and $ Over/Under. If the household's sleeves and the reference's sleeves do not line up one to one, one line describes the mapping between them. This is the "Drift vs. [Reference]" part of the drift-analysis template in the portfolio-rebalance-review skill, which ships in Anthropic's Claude for Financial Advisors plugin.